**Worked example: matching GitBook plugin skills to a docs update**

Suppose a developer has a pull request that changes a product's code, and the product's documentation is a GitBook site. The team uses the GitBook plugin from the Claude Marketplace. Four tasks come up, and each one matches a different skill in the plugin.

The first task is to document the code change. The document-code-change skill does this automatically, and the developer points it at the pull request. Had there been no pull request to hand, a ticket, a thread, pasted context or an existing docs draft would also have been accepted starting points.

Next, a writer wants to reword and reformat one GitBook markdown page in the team's Git-synced repo. Creating or editing such a page is what write-docs is meant for. The skill writes, authors, edits and formats GitBook documentation pages, and it applies equally in an IDE or any text editor.

The third task is to put the work up for review. Working from the agent through the GitBook MCP server, cr-create drives the docs review flow end-to-end: it creates a change request, pushes content, and requests reviewers. If the update alters one existing page and adds a new one, the skill covers both.

Finally, a colleague reviews the change request with cr-review, also from the agent through the GitBook MCP server. That skill is the reviewer-side companion to cr-create, which is the authoring side over the same operations.